`stream.accumulated_message` waits for the end of a Claude API stream in the Anthropic Ruby SDK, and that wait has a consequence for `stream.text`. By the time the message is returned, the stream has been consumed, so a later `stream.text` loop receives no text at all. Here `stream` is the object returned by `client.messages.stream`.

```ruby
# Wrong order
message = stream.accumulated_message      # runs to the end of the stream
stream.text.each { |text| print(text) }   # yields nothing
```

To get both the streamed text and the final message, run the `stream.text` loop first and call `stream.accumulated_message` afterwards.